`blocked_domains` and its counterpart `allowed_domains` put further restrictions on the `web_search` and `web_fetch` tools in Claude Managed Agents (beta). You set them on the tool's entry in the agent toolset, not in the environment's `networking` field. They are relevant for cloud environments with `unrestricted` networking and for self-hosted environments, since neither of those limits the two web tools on its own.